**Spelling the keys for per-action settings**

Yuki is writing a form that lets support staff adjust individual actions of a web-browsing agent. Her draft guesses at labels such as `doubleClick` and `getText`, and she needs the real ones.

The browser toolset (`browser_toolset_20260801`) in the beta Claude Messages API (`POST /v1/messages`) takes these adjustments in its `configs` object, keyed by member name. Accepted keys include `type`, `close_tab`, `double_click`, `file_upload`, `find`, `form_input`, `get_page_text`, `hold_key`, `hover`, `javascript_exec` and `key`. Each key is optional or null and holds the config overrides for that member.

One key needs care. The `type` inside `configs` names a member of the browser family, whereas the entry's top-level `type` identifies the toolset. This JSON entry shows both, with null member values:

```json
{
  "type": "browser_toolset_20260801",
  "configs": {"type": null, "double_click": null}
}
```